A genealogy research assistant stores each chat and generates a closing recap from the full history. Most recaps succeed, but a few chats fail every time with a 400 `invalid_request_error`:

```text
messages.{i}.content.{j}: Input tag 'fallback' found using 'type' does not match any of the expected tags: {tags}
```

The failing chats share one trait. Earlier, a refused turn was retried on another model by server-side fallback, a beta feature of the Claude API, and a `fallback` content block entered the stored messages. The recap call was written without the beta, so the API doesn't accept that block type.

From the moment a history contains a `fallback` block, each later request of that conversation must carry the `server-side-fallback` beta, for example `server-side-fallback-2026-07-01`. That includes the recap call. The developer adds the beta there and keeps it on every request of the conversation.